Claude for Google Workspace, in beta for Pro, Max, Ultra, Team, and Enterprise plans, puts Claude inside a specific Google Docs, Sheets, or Slides file and lets it edit that file. It is not the same as Claude in Chrome, which works across web pages in your browser. It also differs from the Google Workspace connectors, which let Claude search your Drive, Gmail, and Calendar from claude.ai.